Claude Code self-hosted environments, which run sessions on infrastructure an organization operates, are customizable. The organization can pre-install compilers, SDKs and internal CLIs in its environment, with the result that every session starts ready to build. Anthropic gave this customizability as one of the key reasons preview program organizations adopted self-hosting.